**How xlsx-author builds a workbook**

The xlsx-author skill in the earnings-reviewer plugin of Anthropic's financial-services repository gives Claude a build method in two steps: write a short Python script, then run it with Bash. The library it names for the script is `openpyxl`. Its sample script opens with these imports:

```python
from openpyxl import Workbook
from openpyxl.styles import Font, PatternFill
```

The script is what writes the `.xlsx` file to disk during a headless run.